Before a fundraising talk on Zoom, a charity's volunteer web developer has two jobs: revise what the sign-up form asks, and change where certain signed-up people stand. The Zoom Meetings API treats these as registration questions and registrant status, both under a webinar's `registrants` path. According to the Zoom plugin's endpoint reference in Anthropic's knowledge-work-plugins repository, the calls are:

```
GET   /webinars/{webinarId}/registrants/questions
PATCH /webinars/{webinarId}/registrants/questions
PUT   /webinars/{webinarId}/registrants/status
```

The developer lists the current questions with the GET, operation ID `webinarRegistrantsQuestionsGet`, and updates them with the PATCH, `webinarRegistrantQuestionUpdate`. A registrant's status is updated with the PUT, `webinarRegistrantStatus`. The methods differ: PATCH for questions, PUT for status. Neither path includes a registrant ID, and both are relative to `https://api.zoom.us/v2`.